**The verifier in the Agent SDK Development Plugin gave me warnings. My understanding is that my app should still work despite them. Is that right?**

Yes. The README of the Agent SDK Development Plugin (agent-sdk-dev, in anthropics/claude-plugins-official) states that warnings "don't prevent functionality but indicate areas for improvement." The plugin has two verifier agents, `agent-sdk-verifier-py` for Python and `agent-sdk-verifier-ts` for TypeScript, which check Claude Agent SDK applications for correct setup and best practices. Their reports list warnings about suboptimal patterns separately from critical issues, which do prevent functionality. When a verifier reports warnings, the README's advice is to review the specific warnings in the report and then check the SDK documentation references that the report provides.